`Container.OfString` accepts a bare container id on a `client.Messages.New` request in the Anthropic Go SDK. It is non-beta and meant for requests in which no Agent Skills are in use. Two cases call for it: a `pause_turn` continuation, and keeping files across requests. A request that does use skills puts the id in `OfContainers.ID`, next to the same `Skills` list.

```go
if response.Container.ID != "" {
    next.Container = anthropic.MessageCreateParamsContainerUnion{
        OfString: anthropic.String(response.Container.ID),
    }
}
```